**Q: I've got a Python backend and a TypeScript worker, and both need to call Claude Models on Google Cloud (Anthropic managed). What do I install for each?**

For the Python backend, install `anthropic` with the `google_cloud` extra:

```bash
pip install -U "anthropic[google_cloud]"
```

For the TypeScript worker, install the Google Cloud package from npm:

```bash
npm install @anthropic-ai/google-cloud-sdk
```

Watch the spelling, since the Python extra uses an underscore (`google_cloud`) while the npm package uses hyphens (`google-cloud-sdk`). In both languages the package provides `AnthropicGoogleCloud`, the SDK client for Claude Models on Google Cloud (Anthropic managed). That client is in beta. It resolves your Google credentials and builds the base URL from your project, location, and workspace ID.